Lower model accuracy and slower performance are the costs of leaving screenshot resizing to the API, compared with building the scaling into your own tools. To stay clear of image resizing issues, screenshots should not be sent above the XGA/WXGA display resolutions (XGA measures 1024x768). Both the claim and the recommendation come from the README for the Anthropic Computer Use Demo in the anthropics/claude-quickstarts repository.